**Where programmatic tool calling is available**

Programmatic tool calling lets Claude write a script that calls your tools, which the code execution tool then runs in a container so that only the script's printed output reaches Claude. It runs on three platforms: the Claude API, Claude Platform on AWS, and Microsoft Foundry deployments hosted on Anthropic. The model matters too, because Claude Haiku 4.5 doesn't support the feature. Confirm both the platform and the model before restructuring an agent around it.